# Pictures in Claude Code mods: `Image` and `Client`

A mod for Claude Code builds its interface from elements such as text, boxes, buttons and fields. Two elements, `Image` and `Client`, handle pictures and motion. Their props appear in the type declarations for mods.

`Image` displays a PNG or raw pixel data. It works on two surfaces: the terminal and the Desktop app. `Client` has a different job. It marks out a region whose contents come from a second file that the mod's author writes, and it is intended for animation and pointer input.

## Which terminals show the picture

An `Image` becomes a real picture in three terminal emulators:

| Terminal | Minimum version | Extra condition |
|---|---|---|
| kitty | 0.28 | None |
| Ghostty | No minimum listed | None |
| iTerm2 | 3.5 | Claude Code v2.1.305 or later |

Every other terminal shows the element's `alt` text, dimmed, where the picture would have been.

## Why the `alt` text carries weight

The `alt` prop is the whole message for many users, so an author should write it to be understood with no picture beside it. Unsupported terminals are only one trigger. The dimmed text also replaces the picture in a session inside GNU screen, in background sessions, and in a tmux session that fails one of the conditions for drawing inside tmux, among other cases. For a chart, `alt` text such as "chart" leaves those users with nothing, while "Build time fell from 90 seconds to 40 seconds over five runs" delivers the same finding that the picture shows.